Asana agents now handle much of the preparation for a weekly ticket-review call at Cyera, according to Joe Tustin, the company's Principal Technologist for Applied AI. The meeting used to run at least an hour every week. Now everyone has their own Asana agent, and the agent belonging to the person who manages the call contacts all the others to make sure everything is up to date. Tustin said this saved her around 12 hours a week, with Claude doing the heavy lifting.